After an icon-optimizing script ran over a vinyl-record marketplace's templates, the Claude logo on the login and billing controls turned black. The developer needs the original color back and doesn't want to guess it from a screenshot.

The value is `#D97757`. Both button samples for Claude Platform OAuth, the sign-in button and the Linked billing button, draw the logo as an SVG with a single `<path>`, and the color is that path's `fill` (path data shortened here):

```html
<path fill="#D97757" d="..."/>
```

Restoring that attribute in each template fixes both controls. A tint to match the marketplace's palette isn't an option: of the button's look, only the size and the choice of light or dark button may change. Claude Platform OAuth is prerelease software in beta, its endpoints, parameters and behavior can change, and it might not be suitable for production use.